**Q: After Anthropic approves my Linked billing app, do I flip a setting to let real customers in?**

There's nothing to flip, because approval makes the app live. A submitted Linked billing app (Claude Platform OAuth beta) shows **In review** until Anthropic decides. On approval, the OAuth apps page in the Claude Console lists it as **Active**, and **Who can link** changes from **Test users only** to **Any Claude user**. The Console also hides the **Test users** list, but the connections that your test users made remain in place. If Anthropic invoices your organization for its API usage, known as invoiced billing, Anthropic doesn't review your app at all.